**My mod's drawing doesn't show up in its pane. I added one extra prop; surely unknown props are just ignored?**

They aren't. A Claude Code `ui.render` hook fails when the element tree it returns has a prop that an element doesn't take, or a child where none belongs, and the drawing doesn't appear. Look for a `hook skipped` line, which names your mod and the rule the tree broke. A `Text` in a pane written like this:

```javascript
Text({ bogusProp: true, children: ['Count: 0'] })
```

produces:

```text
my-mod: ui.render hook skipped: returned the wrong shape (a tree Pane refuses: Text prop "bogusProp" is not allowed)
```

Remove the prop that the line names, and check the rest of the tree for misplaced children.